On a newspaper's fact-checking desk, a developer inherits an agent and wonders which web tools' results it is barred from following as links. The Anthropic Terraform provider, currently in public beta, answers this through its `anthropic_beta_agents` data source, which returns Claude Managed Agents with read-only details. The exclusion list is at:

```
items.tools.agent_toolset_20260401.configs.web_fetch.url_sources.server_tool_results.except.tools
```

Here `server_tool_results` covers results from the `web_search` and `web_fetch` tools, and `except.tools` names the tools whose results do not contribute URLs that may be fetched. The list has between 1 and 128 entries, and no two share a name. An empty list is rejected, so it cannot be used to mean "exclude nothing". The way to leave out no tool's results is "all", a separate variant beside `except`.